**I'm typing out handlers for the tab actions in Claude's browser use tool. What comes in, and what should a successful handler hand back?**

Inputs split two and two: `new_tab` and `list_tabs` receive nothing, while `switch_tab` and `close_tab` each require a `tab_id`. The success output is identical for all four members of `browser_toolset_20260801`: exactly one `browser_state` block, the content block in which your application reports its open tabs. Leave out confirmation text and screenshots. If two tabs were open and `close_tab` removed `tab-2`, the block would be:

```json
{
  "type": "browser_state",
  "tabs": [
    {
      "tab_id": "tab-1",
      "title": "Documentation",
      "url": "https://example.com/docs",
      "active": true
    }
  ]
}
```